Before splitting customer traffic into Claude Console workspaces to offer zero data retention (ZDR) on Covered Models, a platform should check which arrangement it is setting up, because the workspace steps serve only one of two. If the goal is Enterprise Frontier Safeguards (EFS), these steps do not apply, and the instructions are found in the developer docs. The Console steps for creating workspaces, turning on 30-day retention and routing requests belong to Legacy ZDR.